A developer may want certain tool calls by a Claude Managed Agents agent to wait until they are approved, while others go ahead or are checked by the server. That choice among allowing, awaiting approval and server checking applies to built-in, MCP and custom tools alike. The settings that express it are permission policies.